A plant that finishes setting up Claude for Manufacturing, Anthropic's plugin for plant work, receives three things: a list of what is still missing, the skills limited by those gaps, and connection options for each additional system it named. To get there, the plugin asks about the ERP, CAD, maintenance and document systems in use and tests the four it works with. It also accepts a drop of available documents, skipping questions they already answer, and learns the exports, shift pattern and vocabulary. The skill that does this is `onboarding`.